No metric had been isolated for any one AI assistant, so the improvement engineers described could not be credited to a single tool. What the company did have were positive signals across the board and engineers reporting greater satisfaction with their tooling; "Sentiment's up," developer infrastructure lead Scott MacVicar said. These results come from Anthropic's customer case study of Stripe, where Claude Code was one of six coding assistants enabled.